`fmt.Fprintf(os.Stderr, ...)` and `fmt.Fprintln(os.Stderr, ...)` write to standard error (stderr) explicitly, because the destination is passed as the first argument. In a STDIO-based Model Context Protocol (MCP) server written in Go, they are safe for logging: stdout stays free for JSON-RPC messages, which stray output would corrupt. They differ from `fmt.Printf()` and `fmt.Println()`, which write to stdout and must not be used in such a server.

```go
// Good (STDIO)
fmt.Fprintln(os.Stderr, "Processing request")
```